A logistics company runs its route-review agent in Anthropic's cloud and is now moving some jobs to its own machines. The engineer handling the move wonders whether the code that gives the agent its long-term notes needs a second version.

It does not. Claude Managed Agents memory stores (beta), the document collections that persist across sessions, are attached the same way for cloud environments and self-hosted environments: a `memory_store` entry in the `resources` array at session creation. The difference lies in what else that array may hold, since self-hosted environments accept only `memory_store` resources, so other resource types must be dropped for those sessions.

Platform matters too. On Claude Platform on AWS, sessions on self-hosted environments can't attach memory stores, and Claude Models on Google Cloud (Anthropic managed) doesn't support them for self-hosted sessions either.